Every month a freelance bookkeeper sees the same kinds of token payments arrive for a client, mixed with trades and with coins moved between the client's own wallets. Sorting each line by hand takes him most of a day.

If the client's books are in Breezing, the crypto accounting software, the Breezing connector lets Claude take on three parts of that sorting. Claude can categorize transactions by assigning accounts from the user's chart of accounts, the list of ledger accounts the books are kept in. It can create rules for recurring patterns and apply them. It can also group trades and internal transfers. According to the Breezing listing in the Claude marketplace, every tool that changes data is flagged, so Claude asks him to confirm before it writes.